Tidying a server, a new operations hire finds an ever-growing file of JSON lines and is about to add it to the nightly log rotation. The file is `state/ledger.jsonl`, the agentpolicy ledger from the openshell-policy reference in `anthropics/claude-quickstarts`, and he should leave it where it is.

The ledger is state, not a log. Stops, circuit breaker counts, which proposals were decided and which NVIDIA OpenShell sandboxes agentpolicy made for Claude Managed Agents sessions are all read from it. It must never be rotated, truncated or moved. A stop in the part that went is no longer in force, and every sandbox whose record went is replaced at its next work item, `/workspace` included.

What he should do with the file is back it up and ship copies of it. `agentpolicy status` prints which ledger file is in use.